**Should my `betas` list stack all the MCP client versions?** *I assumed these were cumulative, like migrations, so my Python call through an MCP tunnel currently has this:*

```python
betas=["mcp-client-2026-11-21", "mcp-client-2026-09-15", "mcp-client-2025-11-20"],
```

One is enough. For MCP tunnels on Claude Platform, a research preview that connects a workspace to private Model Context Protocol (MCP) servers, the Messages API requires `mcp-client-2026-11-21` or `mcp-client-2026-09-15` or `mcp-client-2025-11-20`. The three are alternatives, so a request needs a single one of them rather than the full set. In the Python SDK, you can trim that argument of `client.beta.messages.create` to one entry:

```python
betas=["mcp-client-2025-11-20"],
```

The chosen value travels in the request's `anthropic-beta` header, following the standard MCP connector format.